# Wrong review thread ID in a pull request reply from Claude Code

When Claude replies to a pull request review thread with an ID that comes from some other repository's pull request, the remedy is a fresh lookup: tell Claude to find the review thread's ID again. Claude Code signals this situation with the text `a thread ID in this reply belongs to another repository's pull request`, whether you work in the CLI, the Desktop app or a cloud session.